**Picking a language for the process that serves your sandbox**

Language choice is narrower for a self-hosted Claude Managed Agents (beta) worker than for other SDK use. Write it in Python, TypeScript or Go, or skip the SDK and run `ant beta:worker poll` from the `ant` CLI. Claude Models on Google Cloud (Anthropic managed) is the exception, since it supports neither route and needs a worker you write yourself. Java, Ruby, PHP, C# and Rust are off the list because their SDKs lack the worker helpers, namely the poller and `EnvironmentWorker`.